**Q: Anthropic asked for changes to our connector submission. Where do I read what they want, and what happens after that?**

Open the submissions dashboard in the Claude developer portal at claude.ai/directory/manage. It lists every submission your organization has made to the Claude directory, each with its current status. Open the submission in question to reach its detail page, which holds the full details along with any reviewer feedback. When Anthropic requests changes, that detail page is where the feedback appears. You address the points raised and then resubmit from the same page.